**Just confirming: with internal-only ingress on the Claude Gateway Terraform module for Cloud Run, I don't need a load balancer or a certificate of my own?**

Correct. When ingress is `INGRESS_TRAFFIC_INTERNAL_ONLY`, the `public_url` value in `gateway.yaml`, the gateway's config file, stays the service's `run.app` URL. That URL uses a Google-managed certificate, so you need neither a load balancer nor your own certificate.

One limit applies. Internal ingress alone does not let corporate on-prem clients reach `run.app`. If your users sit on an on-prem network, they need additional private networking, which belongs to the operator or network team and which Cloud Run does not create for you.